Suppose a user runs a session in the Claude add-in for Google Sheets on their machine, signed in with a Claude Enterprise account. Its transcript is captured, as it would be for the Google Docs and Google Slides add-ins, Claude in Chrome, Claude for Microsoft 365, Claude Science, Claude Code, or Cowork on that machine. Being signed in with the Claude Enterprise account is the condition for capture. The organization retrieves such transcripts from the local session endpoints of the Compliance API.